**A common pagination shortcut that loses preference records**

Stopping as soon as a page comes back underfilled can cut an export short on the Claude Compliance API user preferences endpoint, which is in beta and open only to Claude Enterprise organizations. With `limit=100`, a response of 12 records, or even an empty `data` array, is not necessarily the final page. The client should go on requesting pages until the response itself signals the end. That signal is a `null` in `next_page`, which coincides with `has_more` being `false`.